A hotel group is building a Claude-based assistant for general managers. The developer has collected 26 small instruction packages covering staffing, housekeeping, pricing and events, and planned to attach them all to every call.

That plan doesn't fit. The packages are Agent Skills, and Claude API requests support a maximum of 20 Skills for each request. When a role needs more than a single request supports, there are two options to consider.

The first is consolidating narrow Skills into broader ones, such as merging several housekeeping Skills into one. A merge should go ahead only when evaluations confirm that the combined Skill performs as well as the Skills it replaces.

The second is routing requests to different Skill sets based on task type. A pricing question would then go out with the pricing Skills, and a staffing question with the staffing Skills.